**Q: The export finished, but the final screen lists items it skipped, and I need some of them. How do I get them included?**

For a Claude Desktop on third-party (3P) export, apply whichever of these fixes matches your case, then export again:

* **Windows:** close other programs first. The export can leave out a file that another program has open.
* **Old device on a version before 6.6395.0:** update it. Earlier versions leave out a project's files, a session's attached files, or a session's output files when any of these totals more than 100 MB.
* **A design or slide deck is listed, and you chose Last 30 days or Last 90 days:** choose **Everything** instead.

If the items still appear on the last screen, ask your administrator to copy your data.